"Why can't I see your renewal scorer?" a sales rep asks Dana, who saved the tool in Claude last week and assumed the whole team had it.

Dana built a Claude plugin, a set of files that teaches Claude her scoring workflow, and saving it added it to her own account. Sharing a plugin with teammates isn't automatic. She has four routes:

- Send it as a `.plugin` file.
- Host it on GitHub, which lets teammates get her updates.
- Ask an admin to provision it across the organization.
- On Team and Enterprise plans only, select Share to give it to specific people.

Until she takes one of these steps, the scorer doesn't reach the rep. If she expects to keep adjusting the criteria, GitHub fits; if the whole company needs it, the admin route does.